With a cloud environment ready, a contractor on a solar-panel quoting tool goes straight to starting a run and finds that he has nothing to put in the `agent` field of his TypeScript call.

He skipped the required first step. In Claude Managed Agents (beta, under `client.beta`), a session needs an agent that already exists, so `client.beta.agents.create()` comes before any session. The object it returns supplies what the session refers to, in one of two forms: the bare ID, `agent: agent.id`, or an object that also names the version.

```typescript
// agent and environment were created earlier, during setup
const session = await client.beta.sessions.create({
  agent: { type: "agent", id: agent.id, version: agent.version },
  environment_id: environment.id,
  async_tools: { type: "enabled" },
});
```

Because agents are persistent, he creates the quoting agent once in setup, stores its ID, and reuses it for later sessions without creating it again in the request path.